**Q: Total beginner here. What tools and prompt would make Claude request several things at once, so I can watch it happen?**

Give it two small tools and a question that needs both. Define `get_weather` with a required string `location` and `get_time` with a required string `timezone`. Each definition has `name`, `description` and `input_schema`. Set `ANTHROPIC_API_KEY` in your environment, then run this Python request, which should trigger parallel tool calls on `claude-opus-5-6`:

```python
client = Anthropic()
tools = [
    {
        "name": "get_weather",
        "description": "Get the current weather in a given location",
        "input_schema": {
            "type": "object",
            "properties": {"location": {"type": "string"}},
            "required": ["location"],
        },
    },
    {
        "name": "get_time",
        "description": "Get the current time in a given timezone",
        "input_schema": {
            "type": "object",
            "properties": {"timezone": {"type": "string"}},
            "required": ["timezone"],
        },
    },
]
messages = [
    {
        "role": "user",
        "content": "What's the weather in SF and NYC, and what time is it there?",
    }
]
response = client.messages.create(
    model="claude-opus-5-6", max_tokens=1024, messages=messages, tools=tools
)
```

Look for more than one `tool_use` block in `response.content`.